# Troubleshooting Enterprise Admin API key scopes

Each entry below describes a gap between what a developer expects from an Enterprise Admin API key and what its scopes (the permissions selected on the key) allow.

**The key uploads plugins but can't read them.**
The key probably holds `write:plugins` alone. A write or delete scope gives no access to read endpoints, so select `read:plugins` too. Only `write:ip_allowlist` behaves differently: it reads the organization's IP allowlist as well as replacing it, through endpoints that are in beta.

**The key sends invites but can't put the invitee in a group or assign the `managed` role.**
`write:members` creates invites, but it isn't enough for these actions. Both `write:members` and `write:rbac_groups` have to be selected to assign groups on an invite. The `managed` role has the same requirement, on an invite and on a role change.

**An audit key can't fetch spend limits or usage reports.**
`read:org_audit` covers reads in user management, the Compliance API, the Plugins API, the Connectors API (beta), and the IP allowlist (beta). It stops there, and the Spend Limits API and the analytics APIs fall outside it. Those reads need `read:spend_limits` and `read:analytics`.

**A new compliance key doesn't see all linked organizations.**
Linked organizations are the Claude Enterprise organizations held by one parent organization. Check where the key was made. Compliance API scopes on a new key cover all linked organizations only when the key was created at admin.claude.com.